**The app's network traffic in Claude Desktop on 3P**

The app, meaning the Claude Desktop window itself, is one of three parts that make most of the network connections in Claude Desktop on 3P. Its own traffic includes sign-in, the connection test, Web Fetch in the Claude tab, remote managed MCP servers, and sync of the plugin marketplaces that have been configured. The other two parts are the agent (the Claude Code engine) and the sandboxed shell, and the three do not all resolve a proxy alike.